**A summary in front of old thinking changes its history**

On Claude models with preserved thinking (Claude Mythos 5.2, for example), a thinking block is valid only with the messages that preceded it when it was written. Replacing those messages with a client-made summary breaks the match. If recent turns are kept verbatim, as in keep-tail compaction, the kept turns fail. If the summary is built asynchronously and inserted later, as in background compaction, each turn produced above the swap point fails. An append-only client-side version of either requires the `compact-2026-09-04` beta.